**The `groups = ...` line in `app.py`**

The `groups = ...` line in `app.py` is where the Claude in Office Python bootstrap reference server, from Anthropic's anthropics/financial-services repository, gets a caller's group membership. As written, membership is read from the `groups` claim of the Entra token. If your tenant doesn't emit that claim, the README says to swap this line for a lookup against your internal directory.